A marketing manager opens the company's shared gallery to start a new pitch deck and finds that the layout everyone used last week has gone. He asks the workspace administrator who took it down.

The administrator can look in the Compliance API activity feed. When a Claude Design template or design system is unpublished, which removes it from its organization's shared gallery, the feed records `design_project_unpublished`:

```
GET /v1/compliance/activities?activity_types[]=design_project_unpublished
```

In each result, `design_project_id` (for example "design_proj_01HX...") identifies the project that was unpublished, and the activity also carries an `actor` and an optional `created_at`. Deleting a project is a separate activity, `design_project_deleted`, so if no unpublish event turns up, that type is the next one to query.